**Moving to role-based permissions gradually in Claude Enterprise**

A Claude Enterprise organization doesn't have to move everyone to role-based permissions at once. One team can be migrated while everyone else stays on User, Admin or Owner and keeps drawing permissions from that built-in role. Custom role permissions never restrict Owners or Primary Owners, whose access to all features stays complete. What brings a person under the control of groups and custom roles is setting their member role to "Custom."